The experimental advisor in Claude Code, which provides a second model's input, has a suggested alternative. In its December 21, 2026 changelog entry announcing that the advisor would turn off, Anthropic said that users who still want a second opinion from a stronger model can ask Claude to use a subagent with that model.